**Q: I added a middleware that logs response bodies, and now the PHP SDK can't decode the results. How do I read the body safely? I use streaming too.**

The Anthropic PHP SDK still has to decode the body after your middleware returns, so you must leave it readable. There are two ways to do that once you've read it: rewind the body, or return `$response->withBody(...)` carrying a new body.

Streaming responses, such as those from `$client->messages->createStream()`, need different handling. Their bodies cannot be rewound, so your middleware should return them without reading the body at all. For your logger, that means capturing bodies only on non-streaming responses.